An empty object is a valid synchronous return value for a TypeScript Agent SDK hook, because all eight top-level fields can be left out: the booleans `continue` and `suppressOutput`, the strings `stopReason`, `systemMessage`, `terminalSequence` and `reason`, the `"approve"` or `"block"` value `decision`, and `hookSpecificOutput`. Once event-specific data is included, the event has to be named in `hookEventName`, which selects the permitted companion fields. The type that defines all of this is `SyncHookJSONOutput`.

```typescript
const minimal: SyncHookJSONOutput = {};
const named: SyncHookJSONOutput = {
  hookSpecificOutput: { hookEventName: "PermissionDenied", retry: true },
};
```